# Walkthrough: provisioning a new project channel in Python

A team opens a Slack channel for a launch and wants Claude Tag, which is Claude answering mentions in Slack threads, configured by script. The Claude Tag API is in beta and limited to Claude Enterprise organizations. This call needs an Enterprise Admin API key with `read:claude_tag` plus `write:claude_tag`, and the Python SDK sends the beta header.

**1. Pick the level.** Behavior can be changed for a workspace or for a channel. These instructions concern one project, so they go on the channel.

```python
import anthropic

client = anthropic.Anthropic()

channel = client.beta.organization.claude_tag.slack_channels.create(
    slack={"workspace_id": "T01ABCD2EFG", "channel_id": "C05HJKL6MNP"},
    settings={"instructions": "Summarize launch decisions as short bullets."},
)

print(channel.id)
```

Keep the printed `id` for later changes. Setup doesn't add Claude to the channel in Slack. Setup, removal and Enterprise Grid each fall under channel and workspace rules.

**2. Expect shared ownership.** If someone had already written instructions for this channel in claude.ai or Slack, this call replaces them, because it is the later change. A manual edit made tomorrow would replace the script's text in the same way. The API's value holds no privileged position.

**3. Add tools separately.** Instructions shape behavior, while tool access comes from a Claude Tag Bundle, a named set of access that the API attaches to a channel or workspace. Bundle rules and limits decide whether a Bundle change is accepted or refused, so the script should handle refusals.

**4. Treat credentials and domains as their own steps.** Each has dedicated endpoints. A credential has a type, a domain uses match fields, and both are subject to limits.